`sandbox.autoAllowBashIfSandboxed`, the Claude Code setting that controls whether sandboxed Bash commands skip permission prompts, defaults to `false`. Before v2.1.324, the default was `true`. With `false`, sandboxed commands go through the regular permission flow, so your allow rules and your permission mode decide what happens. The **Mode** tab of the `/sandbox` panel calls this regular permissions mode.

```json
{
  "sandbox": {
    "enabled": true,
    "autoAllowBashIfSandboxed": false
  }
}
```